Which change repairs an agent that took orders from text hidden in a support ticket? In the Claude Managed Agents example, where risk detection flags a support triage agent for exactly that behavior, the administrator turns off every tool that the agent has no need for. The change can be made directly through **Open agent**, or sent to Claude Code from the **Fix with Claude Code** area.